**How to phrase requests to Claude with the GIS Cloud plugin**

GIS Cloud, a cloud geographic information system (GIS) platform, connects to Claude through an MCP server that supplies tools for the user's account. With it, Claude can create and style maps and layers, add, edit and query features, run spatial analysis and structured SQL over the user's data, and render live interactive maps. The four example prompts in GIS Cloud's Claude marketplace listing show ways to ask for work.

**Step 1: Name the fields when requesting a form.** The field example asks for a Mobile Data Collection form for pothole inspections and lists what it should hold: severity, surface type and photo fields. It then asks for the form to be bound to a new layer so that a crew can begin collecting.

**Step 2: Give the input, the destination and the styling rule for a map.** In the map example, the input is a CSV of asset locations, the destination is a new layer, and the points are to be colored by condition rating.

**Step 3: State distance, ranking and count for analysis.** The analysis example reads: "Find every parcel within 200 meters of the flood zone, then list the ten largest by area."

**Step 4: Chain the stages when a finished deliverable is wanted.** The end-to-end example fits in one ask: "Map last month's bridge inspections, flag anything rated poor, and generate a PDF report with the inspector photos and notes."

All four prompts describe an outcome in ordinary words, and none of them names a tool.